# Who is calling an authless MCP server?

Anthropic's `mcp-server-dev` plugin, kept in the GitHub repository anthropics/claude-plugins-official, contains a skill called `build-mcp-app`. One of that skill's reference files, `abuse-protection.md`, deals with hosted MCP servers that run authless, meaning that callers present no token.

Its starting observation is that an authless StreamableHTTP server is reachable by anything on the internet. Three resources are exposed as a result: the server's own compute, any upstream API quota that its tools consume, and the egress bandwidth spent on large `callServerTool` payloads.

Protecting those resources is harder than usual because the server has no per-user identity to work with. Authless mode supplies no token, and the stateless transport supplies no session ID. The caller's IP address is what the rate limiting has to rest on, and its value depends on the client.

Requests from claude.ai are proxied through Anthropic's egress. Every web user therefore reaches the server from the same small set of address ranges, written in CIDR notation:

```
160.79.104.0/21
153.61.216.0/21
2607:6bc0::/48
```

The reference points to https://platform.claude.com/docs/en/api/ip-addresses for these ranges.

Claude Desktop, Claude Code and other MCP hosts behave differently. They connect directly from the user's machine, so their users do have distinct IP addresses. A per-IP rate limit consequently works for these direct-connect clients. For claude.ai, the server cannot tell one web user from another by address and can limit only the aggregate Anthropic pool.